Because a long-running agent can outgrow a single context window, some content has to persist beyond it. One common assumption puts retrieval infrastructure around the model to handle this. Anthropic described a different focus for much of its work: simple mechanisms through which Claude picks what to keep. Claude can summarize earlier context (compaction), or save context to files for later reading (a memory folder). The company set out this position in April 2026, in its Claude Platform article on agent harness design.